**A higher default effort for Pro and Max subscribers**

Leila, a freelance data analyst on a Pro plan, used to begin each Claude Code session by manually turning up how hard the model works before tackling tricky SQL migrations. One week she found the higher level already selected.

The control involved is effort, a level that tunes speed against intelligence. Claude Code 2.1.117, released April 22, 2026, changed the default effort from `medium` to `high` for Pro and Max subscribers using Opus 4.6 or Sonnet 4.6. The change named only those two plans and those two models.

Leila's opening ritual became unnecessary on Opus 4.6 and Sonnet 4.6. When she prefers `medium` for a quick job, she can type:

```text
/effort
```

Version 2.1.111 (April 16, 2026) made that command open an interactive slider when called without arguments, with arrow keys to move and Enter to confirm.